**Handling network interruptions and refreshes in the Zoom plugin's cobrowse-sdk skill**

Transient network interruptions and refresh scenarios are the two situations for which the Zoom plugin's `cobrowse-sdk` skill tells developers to implement reconnection handlers. That guidance appears among the skill's examples, in a file named `auto-reconnection.md` under the heading Auto-Reconnection. The skill belongs to a partner-built plugin for Claude that helps with planning, building and debugging Zoom integrations, and it can be found under `partner-built/zoom-plugin` in the GitHub repository `anthropics/knowledge-work-plugins`.